Managed Agents on Claude Platform, reached through `/v1/agents`, `/v1/sessions` and `/v1/environments`, is rated "No" for both zero data retention (ZDR) and HIPAA readiness, and the rating extends to every sub-feature. One exception exists on the ZDR side: self-hosted Managed Agents under legacy zero data retention (Legacy ZDR). Sessions in Claude Managed Agents are stateful resources, and their transcripts persist until you delete them.